**What's the code to turn an `AnthropicClient` into an `IChatClient` with function invocation enabled?**

With the Anthropic C# SDK, call `AsIChatClient` with the model ID, then add function invocation through the builder. `IChatClient` is the chat interface from the `Microsoft.Extensions.AI.Abstractions` library, so include `using Microsoft.Extensions.AI;`.

```csharp
using Anthropic;
using Microsoft.Extensions.AI;

AnthropicClient client = new();

IChatClient chatClient = client.AsIChatClient("claude-opus-5-6")
    .AsBuilder()
    .UseFunctionInvocation()
    .Build();
```

The chain has four steps. `AsIChatClient("claude-opus-5-6")` exposes the client through the interface for that model, `AsBuilder()` starts a builder, `UseFunctionInvocation()` adds function invocation, and `Build()` produces the final `IChatClient`. The parameterless `new()` configures the client from the `ANTHROPIC_API_KEY`, `ANTHROPIC_AUTH_TOKEN` and `ANTHROPIC_BASE_URL` environment variables.